# How to let users add a plugin marketplace outside Code

These steps are for administrators of Claude Desktop on third-party (3P). `allowedEgressHosts` is the configuration key listing the hosts that can be reached from the sandbox of Claude's virtual machine. The app fetches a marketplace added outside **Code**, and each plugin installed or updated from it, inside that sandbox.

1. **Check the device.** It must run Claude's virtual machine for tasks or for Chat's advanced file analysis. Where the virtual machine can't run, users can add a marketplace only in **Code**. Before Claude Desktop 19.28495.1, only a device that runs tasks in the virtual machine qualifies.
2. **Allow the marketplace's host.** Add it to `allowedEgressHosts`, for example `github.com`.
3. **Allow the hosts behind the plugins.** Add any other host that serves a plugin's files or npm packages, such as `registry.npmjs.org`.
4. **Weigh the exposure.** Claude's web fetch and shell commands can reach every host that you add this way. On a host shared by many organizations, and `registry.npmjs.org` is one, a command can send data to an account outside your organization.
5. **Test by adding the marketplace and installing a plugin.** Two messages point to a missing host:
   - "Network access to “`<host>`” is blocked by egress settings." Add the host named in the message to `allowedEgressHosts`.
   - "`<plugin-name>` is installed, but some packages that come with it couldn’t be installed." Confirm that `allowedEgressHosts` allows the download hosts in the plugin's lockfile.

Claude Desktop 20.24353.0 or later needs no such entries in two cases, each under its own conditions: some private GitHub repositories, and devices configured only by the local configuration file.